If Claude goes looking for a `registration_endpoint` on the authorization server of your MCP connector when you expected it to send a URL as its `client_id`, check the server's RFC 8414 metadata. One setting alone normally isn't sufficient. The metadata should list `"none"` among the token endpoint's auth methods and also declare support for client ID metadata documents:

```ts
client_id_metadata_document_supported: true,
token_endpoint_auth_methods_supported: ["none"],
```

With both present, Claude normally chooses the Client ID Metadata Document (CIMD) approach.